# Support thread: "The eligibility list won't load for us"

*An engineer at a platform company asks a colleague about Anthropic's zero data retention (ZDR) eligibility list, which is used to check which end customers qualify.*

**Question:** Our traffic runs on a cloud platform. I tried `client.beta.user_profiles.eligibility_lists.list(...)` from the Python SDK there and got nowhere.

**Reply:** Both `.list()` and `.download()` work on the Claude API alone. Send them from your company's organization on the Claude API. They need the `platform-efs-attestation-2026-11-05` beta, which the SDK and the CLI attach without any work from you.

**Question:** Done. Now `.list()` gives a 403.

**Reply:** On either call, 403 says the credential doesn't have the required role, which is developer or higher.

**Question:** With a better credential it's a 404.

**Reply:** Confirm that the Platform Zero Data Retention terms were accepted and that the credential belongs to the organization serving your end customers. Access can take a few minutes. If the 404 persists, or `data` comes back empty, ask the account team. One exception: when a platform's end customers apply to Anthropic directly, the platform gets no list and this 404 is expected.

**Question:** It worked after a short wait. What about `.download()` failing?

**Reply:** A 404 there is handled differently: look up the newest version again and pass that ID. For a 503 on either request, retry.

**Question:** Another team wants the file. And what if we couldn't call the API at all?

**Reply:** The account team can send the list as a file; ask for the version's ID too. However it arrives, it is confidential under the Agreement with Anthropic. It is for checking eligibility only, and goes only to people in the organization who need it for that.